**Retrospective: a recipe assistant that got more expensive after a model upgrade**

A team running a cooking assistant on the Claude API switched to a newer Claude model, left the prompts unchanged, and saw spend per conversation rise. The review found three causes in the system prompt.

*Dated instructions.* Much of the wording had been tuned for the previous model, and text written for an older model makes a newer one over-work. Anthropic observed the same pattern in its support-desk evaluation, where unaudited prompts carried to the newer model cost noticeably more per ticket and accuracy didn't move. Audited versions came out cheaper, and in one migration they also scored higher on accuracy. The team ran `prompt-audit`, a subcommand that the `/claude-api cost-optimize` workflow uses as one of its input-token levers. It checks prompts against pattern tables of dated text and returns a report with a proposed diff. Skipping it is reasonable only for a small prompt surface that had a recent audit, and neither condition held here.

*Tool descriptions written twice.* Four paragraphs explained each tool in prose. Because the tool schemas are rendered into the request anyway, those paragraphs were deleted.

*An allergen and substitution handbook in every request.* Few conversations touched more than one chapter, so the handbook became a candidate for a tool or skill that returns sections on demand. The team named two findings that would keep it inline: evidence that most calls consult most of it, since a document in the cached prefix is cheap, or eval misses on questions that depend on a rule the model now has to go and find.

These edits change `system` or `tools`, so they were applied to new conversations only. Conversations already in flight would otherwise have paid for a restarted cache.